A general counsel is handed a large stack of documents in an ongoing internal inquiry. She has two worries. She needs the handful of items that matter brought to her attention, and she needs to be able to check later what was actually looked at.

The `investigation-add` skill in the employment-legal plugin, published in Anthropic's anthropics/claude-for-legal repository, addresses both. It processes document batches against the documented pull criteria, the written criteria for which items get pulled. It surfaces the significant items. It also logs everything reviewed, so that coverage can be verified. The log is therefore wider than the list of surfaced items: a document that was reviewed and not surfaced is still logged. She runs `/employment-legal:investigation-add` with the matter name and attaches the batch. The plugin treats its output as a draft that a lawyer reviews and verifies.